**Flagging inactive developers by lines of code**

*I plan to list everyone whose `lines_of_code` is zero in Claude Enterprise Analytics API user activity and mark them as not using Claude Code. We have customer-managed encryption keys. Sound approach?*

No, that list can include active developers. With customer-managed encryption keys (CMEK), Anthropic withholds some details of Claude Code and Cowork use from usage analytics to protect your data. Inside `claude_code_metrics.core_metrics`, both `lines_of_code` (lines added and removed) and `commit_count` can read zero for someone who worked in Claude Code that day. Switching to `pull_request_count` doesn't fix it, since that field can fall short of the true number of pull requests. For a CMEK organization, none of these three fields should serve as a measure of Claude Code or Cowork use.